During a cleanup of Google Cloud permissions, an administrator at a solar-panel installer removes a role from a service account. The account had started a long agent job that drafts installation quotes. An hour later, the job is still working, and the developer suspects a bug.

The job is a Managed Agents session on Claude Models on Google Cloud (Anthropic managed), the Anthropic-operated Claude API reached through a Google Cloud project. Managed Agents works there through the platform's beta Google Cloud SDK client, such as `AnthropicGoogleCloud` in Python. Access is checked when a session or deployment is created, not while it runs. Revoking an identity's access therefore stops neither a running session nor a deployment. Each needs an explicit stop. A session gets a `user.interrupt` event sent by itself, and a deployment is paused or archived.